Choosing a Python library for PDF work depends on the job. Tables and text come out with pdfplumber, by `page.extract_tables()` and `page.extract_text()`. New documents are built with reportlab's Canvas or Platypus. Scans need converting to images before pytesseract performs OCR, meaning character recognition. Joining files calls for pypdf and `writer.add_page(page)`, and the same library splits a PDF into one page per file. These pairings are the "Best Tool" picks in the Quick Reference table of the pdf skill in Anthropic's anthropics/skills repository.